**Which connectors come with every Claude for Legal plugin?**

Two do: Slack and Google Drive, the latter identified as `gdrive`. Both are shipped in the default `.mcp.json` of all 12 plugins in Anthropic's Claude for Legal suite, according to the connector table in CONNECTORS.md in the anthropics/claude-for-legal repository. Every other connector in that table ships with a subset of the plugins. To confirm what a given plugin includes, check the `.mcp.json` file in that plugin's directory, which CONNECTORS.md names as the authoritative list of default connectors, ahead of its own table.